Priya supports a hospital network's analysts, and on Monday several older laptops report that Claude has lost all of its built-in tools. Her last change was meant only to take Web Fetch out of Code sessions in Claude Desktop on third-party (3P), and her `disabledBuiltinTools` list held a single object entry with `surfaces`. When every entry in that list is an object, a version earlier than 19.9903.0 turns off every built-in tool.

The fix is to keep one plain name in the list:

```json
[{ "tool": "WebFetch", "surfaces": ["code"] }, "mcp__none__none"]
```

`mcp__none__none` suits the job because it matches no tool and changes nothing else. With it in place, the older laptops skip the object and keep their tools, including Web Fetch in every part of the app, until they run 19.9903.0 or later.